**Troubleshooting: Anthropic emailed about a failed bucket or key for an EFS customer**

*Situation.* Your company is a platform that provides Enterprise Frontier Safeguards (EFS) to its customers. An email from Anthropic says that a storage bucket failed its daily check, or that an encryption key was revoked or disabled. The customer has heard nothing.

*Why the customer is unaware.* Anthropic usually sends this email to your organization, not to your customer. Passing the news along is your job.

*What to do.*

1. Work out which customer the bucket or key belongs to. Finding buckets is one part of a platform's bucket lookup and setup work. The other parts are reusing a linked workspace and reviewing the setup files.
2. If the customer holds that key or bucket, tell them, because they fix the failure in their own cloud account.
3. Recover in the same way as for any other failed key or failed bucket.

*Catching the next failure.* The email should not be your only signal. Ask each customer who has their own bucket to check that new objects keep arriving in it. On Claude Platform, your organization can also subscribe to encryption key events and to customer-owned storage events.

*Why bucket ownership matters elsewhere.* The holder of the bucket is also the party that reviews Safety Cases. When your platform holds a customer's bucket, your team reviews them. A customer who holds their own bucket reviews their own Safety Cases, and you cannot respond to those, although you remain that customer's contact for Safety Cases.

*A record you will not find.* On Claude Platform, there is currently no Access Transparency record for safety data in a bucket, so your customers' Sealed Safety Data has none.